**Moving one email domain to a new sign-in app**

Kofi's logistics company is ready to move its warehouse staff's email domain from an old sign-in app to a new one, which he has already added and connected in Claude. He assumed he could save the change now and have people switch over gradually.

Sign-in changes for everyone on that domain as soon as he saves, so he should time it deliberately. In Claude centralized management, routing a domain to an identity provider (a single sign-on, or SSO, application) works like this:

1. On the **Domains** page, verify the domain if needed.
2. Select the pencil icon in the **SSO sign-in at** column.
3. Clear the identity provider the domain uses now, if any, select the new one, and select "Save".

Multiple identity providers are in beta for parent organizations enrolled in centralized management, on Enterprise plans and Claude Platform.